# Practice problem: reproducing a bug at an old commit

**Problem.** A developer wants a Claude Managed Agents session, running in a cloud sandbox, to investigate a bug at one specific commit of `https://github.com/owner/repo`, with the code under `/workspace/investigation`. The repository keeps skills in its root `.claude/skills` directory.

(a) Write the resource entry.
(b) Must the prompt tell the agent to clone?
(c) A teammate merges a new skill to `main` an hour into the session. Does this session discover it?
(d) The bug turns out to involve a second repository. What now?

**Solution (a).** In the TypeScript SDK, this object goes in the `resources` array of `client.beta.sessions.create`, where `commitSha` holds the commit's SHA:

```ts
{
  type: 'github_repository',
  url: 'https://github.com/owner/repo',
  authorization_token: process.env.GITHUB_TOKEN,
  mount_path: '/workspace/investigation',
  checkout: { type: 'commit', sha: commitSha },
}
```

`checkout` chooses the version, and `{ type: 'branch', name: 'main' }` would have chosen a branch instead. `mount_path` is independent of it and sets the clone directory.

**Solution (b).** No. A `github_repository` resource is cloned into the container during initialization, ahead of the agent's execution.

**Solution (c).** No. Skills in the root `.claude/skills` directory load automatically on mount, but discovery occurs once per session against the state checked out at the start. Here that state is the old commit. The automatic loading applies to cloud sandboxes only, which this session uses.

**Solution (d).** Create a new session with two `github_repository` entries in `resources`. Multiple repositories per session are supported, but the set is fixed for a session's lifetime.